Interpreting a value like `chat` in a role's permission list requires knowing the resource it is attached to, because the Anthropic Terraform provider (public beta) documents that `action` values depend on the resource. `chat` is a product-feature entitlement. Values of the form `permission_*` are admin-panel permission entitlements, while `capability_access_all` and `capability_access_all_ga` are blanket capability-access modes. All three categories belong to the `organization` grant returned by the `anthropic_beta_rbac_role_permissions` data source.